Old client code for the Claude API may still contain branches that check responses for two legacy values from the initial `2023-01-01` release. Those checks became obsolete with API version `2023-06-01`, which took the values out of responses. The two values were `exception` and `truncated`, and the version a request uses is determined by its `anthropic-version` header.